**Where options go on an `mcpdo` command line**

Position matters in two ways when writing commands for the MCP Inspector's experimental `mcpdo` client. A connection named with the `@name` shorthand has to be placed ahead of the subcommand. One group of options is more flexible and is accepted on either side of the subcommand, though never after a `--`.

```bash
mcpdo @my-server tools/list --plain
mcpdo tools/list --conn my-server
```

That flexible group is the set of global flags: `--stored-auth-only`, `--catalog` / `--config`, `--connection` / `--conn`, `--plain` and `--format`.